Rafael inherited admin duties at a translation agency last week. The colleague who runs the company's login service has just issued a replacement credential for the Claude connection, and Rafael doesn't know where it goes or how to tell whether it took effect.

This is an update to the single sign-on (SSO) certificate or client secret. The steps are:

1. Open claude.ai/admin-settings/organization for Team and Enterprise plans, or platform.claude.com/settings/identity for Claude Console.
2. In the **Authentication** section, click "Manage SSO."
3. Update the credential: the X.509 signing certificate for SAML, or the client secret for OpenID Connect.
4. Save the changes.
5. Click "Test sign-in" on the same page to confirm that everything works.

Rafael should finish before the old credential expires, because with **Require SSO** on, an expired credential prevents everyone in the organization from signing in.